`beta.messages.count_tokens()` in the `anthropic` Python SDK only ever accepted `output_format` as a dict, and in 1.x it has no `output_format` parameter at all. The non-beta `messages.count_tokens()` differs, as it still takes a type such as a Pydantic model there. On the beta method a schema goes in `output_config`, shown here with a Pydantic model named `Order`:

```python
client.beta.messages.count_tokens(
    ...,
    output_config={"format": {"type": "json_schema", "schema": Order.model_json_schema()}},
)
```